Headers, body, or both: since June 30, 2026, those have been the choices for where a vault credential's value is placed in the outbound requests of a Claude Managed Agents agent. The substitution took place at egress, as the request left. The choice applied to environment variable credentials and was made through a setting named `injection_location`.